**Do I have to write polling and heartbeat code for a self-hosted worker?**

*Coming from other job systems, I expect to implement claim-and-renew logic myself for Claude Managed Agents.*

With the worker helpers, you don't. They run the loop that claims work and keeps it alive, so your code makes no direct calls to those endpoints. The calls you make from your own monitoring or operations tooling are queue statistics and stop, authenticated with your organization API key.

Claude Models on Google Cloud (Anthropic managed) is different: there you write your own worker, and it calls the Environments Work endpoints. The feature is in beta on that platform, on the Claude API and on Claude Platform on AWS.